**Lookup table: unfamiliar content in a checkpoint and how to react**

A verifier of the Access Transparency transparency log (beta, read through the Compliance API) meets input it has not seen before. The baseline checkpoint body is short, as in this illustrative one:

```text
axt.anthropic.com/25f6429a-3293-49bf-afed-cb312911554b
1207
C6C4HzGRqDNlbu54LWCvpDX0NcB5DRTmLcjM4u5vWUI=
```

These are the origin, the tree size in decimal and the base64 root hash. Signature lines come after a blank line. The first 4 bytes of each decoded signature value correspond to a `key_hash` (8 lowercase hex digits) in the `log_keys` array from `GET /v1/compliance/transparency_log/keys`, and the bytes that follow are the signature.

| Observation | Explanation | Reaction |
| --- | --- | --- |
| A fourth body line below the root hash | Checkpoints can carry additional lines, which the signature covers | Keep it in the signed bytes, and ignore it if it is not understood |
| A signature line with another name | It does not name your origin | Ignore the line |
| A `log_keys` entry that has signed nothing | A planned rotation lists the new key ahead of the cutover | Expect it to replace the current key on new checkpoints from some checkpoint on |
| A replaced key still in `log_keys` | Earlier keys stay listed after a planned rotation | Use it for checkpoints saved before the rotation |
| An extra signature whose key hash is not in your local key set | Anthropic can add a key beside the current one and lists it once it is signing | Re-read `GET /keys`, and ignore the line while you do not hold that key |

A verifier that downloads the key set on every run does not need a separate refresh trigger. One that holds keys locally depends on the last row.